**Q: The Claude Approvals check reads "Held by a policy rule". A coworker's says "Held by" with some sentence in quotes. Are those the same problem, and who can help?**

They're handled the same way. In both cases a rule in the repository's policy file is holding the pull request, and the quoted text in your coworker's title is that rule's purpose. Open the summary of the **Claude Approvals** check to see which rule is involved. Then ask whoever maintains the policy file what that rule needs, and push a fix.

If you don't know the maintainer, look at who last changed `.claude/approvals.yml` on the default branch.